**We'd like our monitoring service to hear both when our KMS starts refusing a key that Claude API uses and when it's fixed. Python snippet?**

Create an organization webhook endpoint (beta) that lists the two encryption key events. With an Admin API key in `ANTHROPIC_API_KEY`:

```python
client = anthropic.Anthropic()

endpoint = client.beta.organization.webhooks.create(
    url="https://example.com/anthropic-webhooks",
    name="Key monitoring",
    enabled_events=[
        "external_key.failed",
        "external_key.recovered",
    ],
)

print(endpoint.id)
```

These events cover customer-managed encryption keys: your key management service keeps refusing one, or it works again. The response contains the new endpoint's fields, `id` among them, plus its `signing_secret`. Save that secret securely, since later get and list responses don't include it. The `url` must be HTTPS on port 443 with a public domain name.